The condition `err instanceof Anthropic.APIError || err instanceof TruncatedToolInput || attempt >= 2` marks the errors to rethrow around a streaming beta tool runner in the Claude TypeScript SDK. `TruncatedToolInput` is not an SDK export; the application declares it. Anything that passes the check is retried, which covers unparseable tool-input JSON and a connection dropped mid-stream. Neither of those is an `Anthropic.APIError`.

```typescript
class TruncatedToolInput extends Error {}

for (let attempt = 0; ; attempt++) {
  try {
    // iterate the runner
    break;
  } catch (err) {
    if (err instanceof Anthropic.APIError || err instanceof TruncatedToolInput || attempt >= 2) {
      throw err;
    }
    runner = client.beta.messages.toolRunner({ ...runner.params });
  }
}
```